**Choosing a Zoom scope for user data**

An app that only needs to read a user's profile through the Zoom REST API requests the OAuth scope `user:read`. Reading every user calls for the admin-level `user:read:admin`, while managing every user calls for the admin-level `user:write:admin`. These three appear among the common scopes, meaning permissions an app asks for, in the Zoom plugin's authentication-flows guide within Anthropic's knowledge-work-plugins GitHub repository.